**Counting channels: Slack's total versus Claude Tag's total**

Slack may show more channels in a workspace than the Claude Tag API lists, and the gap is expected. The full channel inventory belongs to Slack. The Claude Tag API, a beta for Claude Enterprise organizations only, assigns an ID to a channel or workspace and includes it in lists only after Claude Tag has a settings record for it. The term for that state is "set up".